Remote Control, the Claude Code feature for continuing a local session from claude.ai/code or the Claude mobile app, is available on five plans: Pro, Max, Ultra, Team and Enterprise. API keys are not supported. Team and Enterprise organizations have an extra step, because an Owner has to turn on the Remote Control toggle in Claude Code admin settings, at claude.ai/admin-settings/claude-code, before members can use it.